An agent upgraded from Claude Sonnet 5.5 to Claude Sonnet 5.6 will get a 400 if it still carries the setting that switched thinking off on the earlier model. Claude Opus 5.6, and every other model apart from Claude Sonnet 5.5, refuses it in the same way. The Claude API reports `"thinking.type.between_tools" is not supported for this model.` Code that targets several models should therefore send `thinking: {type: "between_tools"}` only when the model is Claude Sonnet 5.5.